Ravi, a security engineer at a manufacturer, already has a Microsoft sign-in rule that demands protected apps for Office 365, and another that names the company's Claude SSO. He assumes these also apply to the managed Claude app that plant managers use on their iPhones.

They don't. Claude for Intune, the managed version of Claude for iOS for Enterprise plan organizations, supports Microsoft Entra Conditional Access, but a rule that names only Office 365 or Claude SSO does not cover it.

To require app protection when people sign in to Claude for Intune, Ravi targets the Conditional Access rule at "All resources" and sets Grant to Require app protection policy. Microsoft Authenticator must also be installed on each device. When Conditional Access is in use, Claude for Intune has to be registered in the Entra tenant, which happens when an Entra admin grants admin consent.